The Validity Engage plugin for Claude requires an authenticated Validity account. Users sign in with their Litmus login, so the credentials they enter are their Litmus ones even though the account requirement names Validity. This sign-in is the condition for using the plugin, which retrieves Inbox placement, Deliverability, and Competitor Intelligence & Inspiration data from Validity Engage on a read-only basis.